**Does the Gemini plugin for Claude have anything about networks, or is it just prices and balances?**

It does have network tools. The Gemini MCP plugin in the Claude plugin marketplace, which connects Claude to the Gemini digital-asset exchange, includes two of them:

```
gemini_get_network
gemini_get_assets_for_network
```

These two sit among the plugin's 19 listed tools, next to those for market data, prediction markets, account data and authentication status. The marketplace listing gives their names without describing their parameters or output. Like the rest of the plugin, they fall under the listing's description of Gemini MCP as a secure read-only plugin.